**Checking `isDesktopExtensionEnabled` and `isLocalDevMcpEnabled`**

`isDesktopExtensionEnabled` and `isLocalDevMcpEnabled`, two Claude Desktop policy keys, are checked in that order after Claude Desktop restarts. In a browser on the managed computer, open the **Extensions** page in **Settings** at claude.ai/desktop/settings/desktop/extensions; Claude Desktop shows "Extensions are disabled on this device". Once that check passes, open the **Local MCP servers** settings at claude.ai/desktop/settings/desktop/developer, where Claude Desktop shows a notice that developer MCP servers are disabled on this device. Both checks prove that a feature is off, not which setting turned it off.